**How closely did the duration-switch trials resemble an agent?**

Filler text of roughly 5,000 or 100,000 tokens, scripted one-word assistant replies without thinking blocks, and no tools: those were the conditions behind Anthropic's findings on switching cache lifetimes partway through a chat. Adaptive thinking was on and effort was `high`. The system prompt carried a cache breakpoint, and the rest relied on either automatic caching or an explicit breakpoint on the final block. This was the October 21, 2026 test of changing prompt cache duration mid-conversation, run through the Claude Messages API on Claude Haiku 5.5, Claude Sonnet 5.5, Claude Opus 5.5 and Claude Fable 5.1.